**Getting cloud changes onto your machine**

Claude has changed code in a Claude Code cloud session, and you want a build on your connected computer to include those changes. Ask Claude to push its cloud changes and then pull them into the local folder. That route works if the folder is a clone of a GitHub repository the session can push to. The step is needed because the connected folder and the session's cloud copy of the repository are two separate sets of files.